# Questions and Answers: `anthropic_federation_rule_workspace` in the Anthropic Terraform Provider

These answers cover the resource in the public beta `anthropics/anthropic` provider that enables a federation rule for a workspace.

**How does the documented example supply its two arguments?**

It uses a different style for each. The rule comes from a reference, `anthropic_federation_rule.example_federation_rule.id`, which reads the ID of another resource. The workspace comes from a quoted placeholder, a tagged ID starting with `wrkspc_`:

```terraform
resource "anthropic_federation_rule_workspace" "example_federation_rule_workspace" {
  federation_rule_id = anthropic_federation_rule.example_federation_rule.id
  workspace_id       = "wrkspc_01AbCdEfGhJkLmNpQrStUvWx"
}
```

**Which attribute shows who enabled the workspace for the rule?**

The read-only `created_by_actor_id` does, provided that the actor is known. Its value is a tagged ID in the form `user_...` or `svac_...`.

**Is the time of enabling recorded?**

Yes. The read-only `created_at` attribute states when this workspace was enabled for the rule.

**Why might `workspace_name` be null?**

This read-only attribute carries the workspace's display name, and it is populated when listing. The enable response leaves it null.

**Can Terraform take over a pairing that already exists?**

Import is supported through the `terraform import` command. The import ID has two parts, the federation rule ID followed by the workspace ID, with a slash between them:

```shell
terraform import anthropic_federation_rule_workspace.example_federation_rule_workspace '<federation_rule_id>/<workspace_id>'
```

The order is fixed by that syntax, with `<federation_rule_id>` to the left of the slash and `<workspace_id>` to the right.